The Light connector in the Claude marketplace links Claude to Light, a company finance platform. After it is connected, one group of requests a user can make concerns bills: Claude can be asked to search bills and vendors and to manage payables. Two entries in the connector's tool list carry bill names, `search_bills` and `get_bill_details`.